Hundreds of generated chemistry hints pile up each week at a tutoring startup, and its one content editor cannot read them all. An LLM such as Claude can serve as the grader. The evaluation answers in the Claude Cookbook guide "Retrieval augmented generation" (July 2, 2024) describe the method in three parts. Give the model a detailed rubric, meaning the written standard an output must meet, together with the output to grade. Have it evaluate the output against the rubric. Have it return a binary result, "correct" or "incorrect".

The editor's grading prompt might look like this:

```
Rubric: The hint names the relevant law, does not reveal
the final number, and contains no factual error.
Output to grade: [hint text]
Evaluate the output against the rubric.
Reply "correct" or "incorrect".
```

Binary results are simple to count, and she can spend her reading time on hints marked "incorrect".